A single view across the fleet, taking in control planes, spaces, realms, types, packages, resources and identity providers among its contents, is available from one central API in an Upbound Platform deployment. This claim comes from the Upbound plugin's listing in the Claude marketplace, where it forms part of the text describing the `upbound-hub` skill. The API that provides this cross-fleet view is Upbound Hub.